**I keep hearing "never edit history" with Claude's preserved thinking. A secret landed in an early message and has to be deleted. Am I stuck with it?**

You aren't. On Claude models with preserved thinking, editing earlier content can invalidate later thinking, but safety and privacy take priority over that. Delete the secret from the message that holds it, and from every other message and summary that repeats it. Personal data you must delete is handled the same way.

If the text made it into a compaction block, which is the summary the Claude API writes with on-demand compaction, delete that whole block and start from a summary of your own. Afterward, also delete each `thinking` and `redacted_thinking` block that follows the text's first appearance.